A developer at a property-management firm is setting up an agent that drafts replies to tenants' maintenance requests. She knows which Claude model she wants, and her first draft in Go simply puts its name in quotes next to `Model`.

For Claude Managed Agents in the Go SDK (under `client.Beta`), that field takes a config struct. An agent is a persistent object that holds the model, system prompt and tools, and `anthropic.BetaAgentNewParams` describes it. The model is given as `anthropic.BetaManagedAgentsModelConfigParams`, with the model identifier in its `ID` field:

```go
agent, err := client.Beta.Agents.New(ctx, anthropic.BetaAgentNewParams{
    Name: "Maintenance Replies",
    Model: anthropic.BetaManagedAgentsModelConfigParams{
        ID: "claude-opus-5-6",
    },
})
if err != nil {
    panic(err)
}
```

Here the agent is set to use `claude-opus-5-6`. She runs this call once during setup, stores `agent.ID`, and passes that ID to later sessions instead of creating a new agent for each tenant request.